During a quarterly review of roles, an operations admin sees that the marketing team can reach their computers from their phones and set up recurring automated runs, and he doesn't recall granting either. In a Claude Enterprise organization, those abilities are the Computer access capability and Routines, now listed as Scheduled tasks.

If Computer access or Routines is on for the organization, custom roles that include Chat, Claude Code, Cowork, Chat and Cowork unified, or Claude in Chrome have that capability turned on, so users' access doesn't change. Roles set to "All capabilities" or "All generally available" include both automatically. The marketing role includes Chat, which explains what he found. To restrict either capability, he turns it off under Remote sessions on the role's Capabilities tab.